Users may say "ready to ship" or "looks done" and mean the same thing. A Claude Code plugin agent does not need a separate scenario for each wording; one scenario can note the range in prose, as in "any phrasing — 'ready to ship', 'looks done'". Preferring that over multiple near-duplicate scenarios is a recommendation in the best-practices summary of the agent triggering guide from the plugin-dev plugin's agent-development skill.